**The MCP tunnel service that mounts the whole `data` directory**

Of the three services in the reference Compose file for a Claude Enterprise MCP tunnel, only one mounts the entire data directory, as `./data:/data`. It has no image of its own: it runs `PROXY_IMAGE` with the entrypoint `/setup` and these arguments, taking the tunnel ID and domain from `.env`.

```text
init --api-url=https://api.anthropic.com --output=dir:/data --transport=relay --tunnel-id=${TUNNEL_ID:?} --tunnel-domain=${TUNNEL_DOMAIN:?} --skip-token --register-ca
```

Declared with `profiles: ["setup"]`, this service is named `setup`.